# Getting Claude to check a particular screen

When you want Claude to look at one specific screen of an iOS app, navigate to it yourself first and make the request afterward. This works because user and Claude drive a single simulated device, so whatever state your taps leave the app in is the state Claude sees. The shared device appears in Claude Code Desktop's iOS Simulator pane, a macOS public beta. Wait for any **Claude is using this device** badge to clear before navigating.